**When Claude Code treats a gateway as the Claude API**

In one of its gateway connection methods, Claude Code regards the gateway as the Claude API itself and can't see past it. Whether the gateway passes requests to Amazon Bedrock, Google Cloud's Agent Platform, or another upstream remains unknown to the client. This is the Anthropic Messages format, and a developer selects it by pointing a single variable, `ANTHROPIC_BASE_URL`, at the gateway.

```bash
export ANTHROPIC_BASE_URL=https://llm.example.com
```